**Plugin hooks reach the SSH host without anyone turning them on**

If a plugin's hooks appear on a remote host although no administrator enabled that, the cause is Claude Desktop's default for SSH remote sessions (7.37095.0 or later, macOS or Linux on device and host). A Claude apps gateway that gives Code sessions no `code` settings, for instance because its policies use `cli`, falls under it. So do deployments on an LLM gateway, Microsoft Foundry, Google Cloud's Agent Platform, Claude Models on Google Cloud (Anthropic managed), Claude Platform on AWS, Amazon Bedrock Mantle, and Amazon Bedrock, where hook copying is on by default.